An IT administrator at a school copies a channel code from Slack, something like `C0456EFGH`, and is about to paste it as the identifier in his Terraform block. He pauses, unsure whether it is the right kind of code.

It is the wrong one for that field. In the `anthropic_beta_claude_tag_slack_channel` data source of the Anthropic Terraform provider (public beta), which reads a Slack channel set up for Claude Tag, `id` is the channel's identifier and starts with `slch_`. Slack's own identifiers for the channel are kept separately, in the read-only `slack` attribute. There, `slack.channel_id` starts with `C` or `G`, and `slack.workspace_id` starts with `T`, as in `T0123ABCD`.

```hcl
output "slack_channel_id" {
  value = data.anthropic_beta_claude_tag_slack_channel.staff.slack.channel_id
}
```

That output, for a data source block named `staff`, gives him Slack's code, while `id` remains the `slch_` value.